**Porting notes: moving Claude Managed Agents code to Ruby**

Developers who know Managed Agents from cURL or from another language's SDK should not guess the Ruby names from those shapes. These notes cover four places to check against the Ruby SDK itself.

**Package and import.** The gem is called `anthropic`. Install it with `gem install anthropic` and load it with `require "anthropic"`.

**Two renamed identifiers.** Write `system_:` and `send_(`, each with a trailing underscore. The SDK chose these spellings so that it does not shadow Ruby's `Kernel#system` and `Kernel#send`. After translating a file, search the Managed Agents calls for the versions without the underscore and correct them.

**Environment creation.** The call is `client.beta.environments.create`, which takes a `name` and a nested `config` hash. This example creates a cloud environment with limited networking that allows package managers and MCP servers:

```ruby
environment = client.beta.environments.create(
  name: "my-dev-env",
  config: {
    type: "cloud",
    networking: {type: "limited", allow_package_managers: true, allow_mcp_servers: true}
  }
)
puts "Environment ID: #{environment.id}" # env_...
```

A quick check on the result is the prefix: environment IDs begin with `env_`.

**Agent reference in a session.** A session runs against an agent that was created beforehand. With `agent` holding the object returned by `client.beta.agents.create`, the Ruby call can use `agent: agent.id` or the typed hash:

```ruby
session = client.beta.sessions.create(
  agent: {type: "agent", id: agent.id, version: agent.version},
  environment_id: environment.id,
  title: "Quickstart session"
)
```

The hash has three keys: `type`, set to the string `"agent"`, followed by `id` and `version`.